**Incident review: Claude reappeared in a channel where the pipeline had disabled it**

**Setup.** A platform team at a Claude Enterprise organization managed Claude Tag with scripts that call the Claude Tag API, which is in beta. Those scripts were the team's pipeline, and they ran once a week.

**What happened.** Monday's run turned Claude off in an announcements channel. On Wednesday a colleague opened claude.ai and turned Claude back on there. Nobody on the platform team noticed until Friday.

**Why it happened.** Claude Tag read-only mode was off. In that state a person's change holds until the pipeline sets the value again, and the next run wasn't due until the following Monday. Had the mode been on, claude.ai would have refused the Wednesday change.

**What the mode is.** Read-only mode is a setting for the whole organization that limits manual changes to Claude Tag in claude.ai and Slack. It stops most such changes, though not all, so that the pipeline remains the main source of settings.

**Why it fits this team.** The mode suits two situations: an organization wants changes to Claude's settings to go through its pipeline, or it finds people undoing what the pipeline set. The incident was a case of the second, and the team already wanted the first.

**Effect on the scripts.** None needed editing. All Claude Tag API endpoints respond identically whether read-only mode is on or off, so the weekly run continues to write settings as before.

**Action.** The team asked an organization owner to turn the mode on, and colleagues now send channel requests to the platform team.